# Decision guide: can this project use workload authorization grants?

Workload authorization grants (WAG) give an agent in Claude Managed Agents its own identity at an OAuth-protected MCP server, with no secret for you to store. They suit an agent that doesn't act for one particular user. Check these conditions before choosing them.

**Is beta status acceptable?** WAG is in beta on every model, offered through Managed Agents on the Claude API, and available by request. Requests need the beta header `managed-agents-2026-04-01`.

**Will an identity provider decide which agents get access?** That arrangement is in beta as well. Name your provider when you request access in order to get integration details.

**What is the data handling status?** WAG isn't eligible for zero data retention (ZDR). The one exception is self-hosted Managed Agents under Legacy ZDR. Sessions are stateful resources, and their transcripts remain until you delete them. WAG is also not eligible for HIPAA, a status shared by all Managed Agents sub-features.

**Does the server's URL qualify?** The `mcp_server_url` field of the `wag` credential has firm requirements:

- It holds no more than 2,047 characters.
- It uses the default port.
- Its hostname is public and ASCII, with no dot at the end.
- It contains no username or password.
- It doesn't point to an MCP tunnel.

A server whose only address is an MCP tunnel or a non-default port therefore can't be the target of a `wag` credential.

**Do your vaults already hold a credential for that server?** The general rules for MCP credentials apply to `wag` credentials unchanged, whether the overlap is a duplicate in the same vault or a match in several vaults.